The Model Context Protocol (MCP) is an open standard for connecting AI assistants to the external systems where data lives. Those systems include content repositories, business tools, databases and development environments. In Anthropic's description, MCP "creates a universal connection layer between AI applications and your existing tools and data sources," and it gives a standardized way to link Claude to them.